A strategy associate at a shipping firm already pays for energy research from Rystad Energy, but she spends her mornings opening reports in one window and drafting memos with Claude in another. She wants Claude to look things up in that research directly.

Ask Analytics is the connector built for this. It is listed on the Claude marketplace, and it links Claude to Rystad Energy's analytics library. Once it is added to Claude, Claude can search that library and bring Rystad's latest research, insights and data commentary into the conversation. The associate needs an active Rystad Energy subscription that includes the Ask Analytics entitlement, and she signs in with the Rystad credentials she already has.